**`additionalContext` in a hook's output**

`additionalContext` is the key through which a hook injects text into the model's context in the Claude Agent SDK for Python. A hook is an async function that the SDK calls on a lifecycle event. In the dict that it returns, `additionalContext` sits inside `hookSpecificOutput`, beside a `hookEventName` that names the event. Here the event is `UserPromptSubmit`, which fires when a user message is about to go to the model.

```python
async def my_hook(input_data, tool_use_id, context):
    return {
        "hookSpecificOutput": {
            "hookEventName": "UserPromptSubmit",
            "additionalContext": "Injected into the model's context",
        }
    }
```